**What actions does the browser toolset in Claude's beta Messages API offer for working with tabs?**

Four actions in the `browser` toolset manage tabs. To see what is open, `list_tabs` lists all open tabs with each tab's tab_id, title and URL. Opening one is handled by `new_tab`, which creates a new empty tab and returns its tab_id. With `switch_tab`, the tab with a given `tab_id` becomes the active tab, which is the tab that actions without a `tab_id` apply to. Finally, `close_tab` closes the tab with the given `tab_id`. Both `switch_tab` and `close_tab` require a `tab_id` string in their input.